A developer building an assistant for hotel management software has 60 actions to expose, covering bookings, housekeeping, billing and more. Every call should be held to its schema. On Claude Opus 5.5, he wrote a routing layer that picks a small subset of actions for each request, because the whole set didn't fit.

The limit he hit was the cap on strict tools, the tools whose calls are held to a schema through strict tool use. Claude Opus 5.5 allows 20 of them in a request. Claude Opus 5.6 has higher schema complexity limits and allows 256, so 60 strict tools are within that count. Before switching, he should remove or replace nonstandard schema keywords such as `nullable`, since Claude Opus 5.6 returns a 400 error for most keywords outside JSON Schema with strict tool use.